**Where does the law school clinic plugin put deadlines, end-of-semester notes and records of client contact?**

Anthropic's `legal-clinic` plugin (Claude for Law School Clinics) gives each of those records a fixed place:

```
deadlines.yaml
handoffs/[YYYY-term]/_summary.md
handoffs/[YYYY-term]/[case-id].md
client-comms/[case-id]/log.md
```

The file `deadlines.yaml` is the operational deadline ledger. Handoff memos are grouped by semester under `handoffs/[YYYY-term]/`, where a `_summary.md` sits beside one file per case, named `[case-id].md`. Communication logs are kept per case: each case has its own folder under `client-comms/`, and the `log.md` inside it holds that case's record of communications.